# Giving a Bash-Based Claude Agent an Async Route for Long Builds

Suppose a Claude API agent starts a 5-minute build through the bash tool and goes silent until it ends. Async tools let an application answer a call at once with `status: "running"` and send the outcome later, but a bash call doesn't qualify. Bash is an Anthropic-schema client tool, as are the text editor, memory and computer use tools, and calls to these tools can't be async. You need a model that supports async tools, your own tool loop and the latest SDK version.

**1. Define a custom tool for the slow command.** A call can be async only when its tool is a custom tool defined in the request.

**2. Add the wait tool on the first request.** It lets Claude wait for a result. Its `type` is always `wait_20261101` and its `name` is always `wait`. The fields `max_wait_seconds` and `cache_control` are optional.

```python
tools = [
    {
        "name": "run_build",
        "description": "Build one package. A build takes minutes.",
        "input_schema": {
            "type": "object",
            "properties": {"package": {"type": "string"}},
            "required": ["package"],
        },
    },
    {"type": "wait_20261101", "name": "wait"},
]
```

Pass this Python list as `tools` to `client.messages.create`.

**3. Check the remaining exclusions.** Server tool calls, MCP connector tool calls and calls to `wait` itself can't be async. Neither can a call that Claude's code made through programmatic tool calling, or a call whose result has `tool_reference` blocks.

**4. Keep both entries in later requests.** A call whose tool the request no longer defines can't be async. After an async `run_build` call, leave the definition in every later request of the conversation, even once the call has ended, or the request returns a 400 error.